Nadia runs operations at a small design agency, and the agency groups its Claude API work into Workspaces. One engineer has just taken over a client project and needs a different level of standing in that project's Workspace. Nadia wants a call she can put in a script for changes like this.

The Claude API offers a beta organization endpoint for it, named Update Workspace Member. Its job is to change the workspace role that a User holds in a Workspace. Nadia identifies the Workspace and the User by their IDs in the URL, puts the new role in the `workspace_role` body parameter, and sends a POST request to `/v1/organizations/workspaces/{workspace_id}/members/{user_id}`. A successful call returns a `BetaWorkspaceMember` object that shows the engineer's role in that Workspace.